A call centre supervisor fears that one heavy Claude user on her team will drain the team's monthly cap and leave everyone else stuck. She asks the company's developer for an alert that sums the team's spending and compares it with the group's number.

That alert would measure the wrong thing. In Claude Enterprise, a group spend limit is a per-member default, not a pooled budget. Each member who inherits it is gated against their own spend, so one agent reaching the limit does not use up a colleague's.

A useful alert works person by person. With the Spend Limits API, available to Claude Enterprise organizations only, the developer calls `GET /v1/organizations/spend_limits/effective` and compares each member's `period_to_date_spend` with that member's `amount`. Rows whose `source` is `rbac_group` are the ones inheriting a group limit.